**Fingerprint I printed doesn't match the CA that setup added to our MCP tunnel. Now what?**

Revoke nothing, and replace the CA that setup created. That comparison is the checkpoint that follows serving the new certificate when a Claude Enterprise install switches to a certificate authority (CA) that setup added. You print the install's CA fingerprint, and an Owner (Owner or Primary Owner) compares it with the added CA under **Certificates** on the tunnel's page, reached from **Organization settings > Tunnels** in claude.ai. A mismatch sends you to the replacement procedure instead of on to revocation. A match would have led to the tool call test. For a research preview tunnel, these instructions apply only on release 3.0.0 or later.